# Troubleshooting Claude Desktop third-party deployments: Bedrock, model shortcuts and connectors

These entries apply to third-party (3P) deployments of Claude Desktop, which administrators set up through managed configuration keys.

**`aws sso login` fails when the app is opened from Finder on macOS.**
The AWS CLI may not be on the default search path in that situation. Claude Desktop v1.13576.0 (2026-06-16) added the key `inferenceBedrockAwsCliPath` to fix this failure. Set it to the absolute path of the AWS CLI.

**You can't find dedicated region or base URL keys for Bedrock Mantle.**
Bedrock Mantle became an inference provider option in v1.13576.0, and it reused two keys that already existed: `inferenceBedrockRegion` and `inferenceBedrockBaseUrl`. It authenticates with either a bearer token or a credential helper.

**A tier shortcut such as opus or sonnet points to a model name your provider doesn't route.**
A shortcut can resolve to a canonical model name that the provider may not handle. v1.13576.0 added two fields to managed `inferenceModels` entries, `anthropicFamilyTier` and `isFamilyDefault`. Tag each configured model with the Claude tier it stands in for, and the shortcuts resolve to your own configured model IDs.

**A connector extension won't install from a local file.**
This is expected after v1.15200.0 (2026-06-23), which removed support on 3P deployments for installing connector extensions from local `.mcpb` and `.dxt` files.

**You're unsure whether a flat bootstrap response must be rewritten.**
v1.15200.0 published the v2 bootstrap-response JSON schema, which uses a nested format. As of that release, the v1 flat schema remained supported.